# Reading two Anthropic experiments on changing a cached Claude conversation

Anthropic measured two separate questions about mid-conversation changes under prompt caching: in what form to send a change, and when to send it.

## Experiment 1: the form

This test used the Messages API with Claude Fable 5.1, Claude Opus 5.5 and Claude Sonnet 5.5. The cached conversation was about 100,000 tokens long and contained the model's first reply along with its thinking. Each change was sent both ways.

| Change | Form that invalidates the cache | Form that keeps it | Cost ratio |
| --- | --- | --- | --- |
| Instructions | Edit the system prompt: up to $1.26 USD | Mid-conversation system message: up to $0.026 USD | About 25 to 50 times |
| Effort | Change top-level `effort`: up to $1.02 USD | Per-message effort (beta): up to $0.026 USD | 20 to 40 times |

Support for the two in-message forms depends on the model, so check it before relying on either.

## Experiment 2: the timing

The second test ran long issue-triage sessions on an earlier Claude model that does not run the prefix check (on models that run it, edits to the system prompt or `tools` can get a 400 error). Sessions began at low effort, then moved to default effort and gained one tool. Cost per session depended on where those changes fell relative to compaction, which stops a session from carrying its whole history forward:

- Mid-session: $0.95 USD
- On the request that triggered compaction: $0.92 USD
- On the first request after compaction: $0.75 USD

Accuracy stayed within run-to-run noise.

## A number to handle carefully

Sessions with no changes cost $0.81 USD. That does not show that changes save money. Those sessions used default effort from the start, and two of them compacted a second time, so the comparison is not like for like.